**Lab notebook: prompt experiments against a Managed Agents session**

*Setup.* Testing a summarizer agent on Claude Managed Agents from the `ant` CLI. The agent and environment IDs came out of `claude-lock.json`, the file that `ant apply` writes, for example `ENV_ID=$(jq -r '.resources["./environments/cloud.yaml"].id' claude-lock.json)`. The key has to match the path shown in the plan.

```sh
SID=$(ant beta:sessions create --agent "$AGENT_ID" --environment-id "$ENV_ID" --title "Trial 1" --transform id -r)
ant beta:sessions connect "$SID" -v
```

*Entry 1.* `connect` attaches to a session that already exists, which is why `create` comes first. It showed the transcript so far, kept updating live and gave me an input line. With `-v` (same as `--verbose`), tool inputs and results, token usage and status events were visible from the start. Ctrl+O hid them, and a second press brought them back.

*Entry 2.* Wanted a three-line instruction and pressed Enter after line one, which sent it. Alt+Enter or Ctrl+J inserts a newline instead. Retyped it with Ctrl+J.

*Entry 3.* PgUp to reread an early tool result. The view stopped following new output, which is what scrolling up does. PgDn scrolls down, and End resumed the live follow.

*Entry 4.* Left for lunch with Ctrl+D on an empty input line (Ctrl+C also detaches). The session kept running without me, and reconnecting reloaded the entire history.

*Entry 5.* Connected to last week's archived session for comparison. I could read it but not send anything. Archived and `terminated` sessions are read-only.